# Incident review: a release pipeline stalled on approvals with Claude Fable 5.2

**What happened.** Three Claude Fable 5.2 agents shared the work of preparing a release. They held routine steps and asked for approvals that nobody required, and the release waited until morning.

**Cause.** Cautious instructions had accumulated from past sessions in memory, notes, and instruction files. Claude Fable 5.2 follows such instructions closely, which can lead to unnecessary approval requests. Anthropic's early testing found this pattern mostly when several agents worked together.

**Findings and fixes.** The remedy was to remove outdated instructions from the agents' context.

| Instruction found | Effect | Change |
|---|---|---|
| "never retry", left from a resolved outage | The agents kept obeying it | Deleted |
| "stop and review at the first error" | Blocked autonomous work | Narrowed to errors in the publish step |
| "never delete files" | Old build artifacts stayed untouched | Reworded to "ask for approval before deleting files" |

The third row reflects a general trait of Claude Fable 5.2: an instruction that contains "never" is treated as absolute. When the model should keep responsibility over an action, the exception has to be spelled out.

**A rejected proposal.** One engineer suggested telling the agents to act more freely. That wording is too vague, so the team listed the routine steps that need no approval:

```text
You can run tests, rerun failed builds, and update the changelog without asking for approval.
```

**What stayed.** The pipeline still has its own confirmation step for risky or irreversible actions, including publishing the release.

**Rollout.** The edits applied to new conversations only. On Claude Fable 5.2, resuming a stored conversation after a change to `system`, `tools`, or an earlier message can fail with a 400 error.